A software consultancy deploys Claude Desktop 3P to its developers and wants them to use the app for coding only. The IT manager sees a tab where quick conversations and longer jobs live together, which nobody switched on, and she worries that removing it will break coding work.

That tab is Unified Claude, which brings chats and longer tasks together in one experience. Current versions of Claude Desktop have it on by default. Turning it off in the Enterprise Admin Console, where Anthropic hosts the organization's configuration, turns off the Claude tab and has no effect on Code.

She goes to **Organization settings > Desktop 3P > Capabilities**, turns off **Unified Claude** under **Allowed surfaces**, and clicks **Save changes**. A group's permission policy has a separate switch, so a group whose policy keeps it on has to be changed in that policy.